**Connector counts that stay at zero**

A systems administrator runs Claude for Excel on Google Cloud Vertex AI. The MCP servers from her deployment's configuration work, yet her OpenTelemetry dashboard shows none connected.

Claude for M365 reports three counts on `agent.query`, each turn's root span. `mcp.configured_count` covers MCP servers that were connected or failed when the add-in finished loading the connectors of the user's Claude account, including servers from the deployment's configuration. `mcp.connected_count` is the subset that was connected, and `mcp.failed_count` is the subset that had failed to connect.

On a third-party platform connection, including one managed from the Enterprise Admin Console, the add-in does not load a Claude account's connectors, so the counts read 0 even while servers are connected. Her zeros are expected and say nothing about the health of those servers.